The workshops at Code w/ Claude London 2026 ranged from going beyond the basics with Claude Code to optimizing thinking budgets and effort levels across Anthropic's models. Anthropic said that it demonstrated at the event how the company itself, along with customers like Spotify, Base44 and Legora, was already recapturing the experience of going directly from an idea to a running program.